Elena's Python job at an accounting firm crashes on `int("12050.5")`. It was computing how much budget a colleague had left right after his request for more was granted, and it assumed that spending always came in whole cents.

The value comes from `spend_summary`, the per-member effective-limit row in the response of the Claude API's Approve Spend Limit Increase Request endpoint (beta). The object contains `actor`, `amount`, `auto_raise`, `currency`, `period`, `period_to_date_spend`, `scope`, `source` and `spend_limit_id`.

`period_to_date_spend` is the member's spend so far in the current period, as a decimal string in the minor unit of `currency` (cents for USD). Metered usage is not rounded to whole cents, so it can carry up to three decimal places, as in `"12050.5"`. Elena parses it as a decimal instead. It reads `"0"` when the spend reading is temporarily unavailable, and `spend_summary` can be `null`.